# Two Documents from /vendor-ai-review: Full Report and Attorney Brief

The `/vendor-ai-review` skill in the ai-governance-legal plugin (anthropics/claude-for-legal) defines a full report on a vendor's AI terms and, in one situation, a short brief.

| | Full report | Attorney brief |
|---|---|---|
| When produced | As the output of the review | Before a signature recommendation, when a non-lawyer has had no attorney review |
| Form | Titled "Vendor AI Review: [Vendor Name]" | A 1-page summary |
| Identifies | Document reviewed, date, use case(s), governance tier (Standard, Elevated or High) | Vendor and use case |

The brief also lists the key terms reviewed (data use, liability, auditability, model change, human review), divergences from policy, what is being accepted, what could go wrong, and questions for the attorney.

The report has six sections:

- **Bottom line** gives two sentences on whether deployment can proceed and what must change first, with issue counts by 🔴🟠🟡🟢 severity.
- **Term-by-term** covers each contract term.
- **AI addendum status** records Present or Absent.
- **AI policy consistency** reports the cross-check of vendor terms against policy commitments in the plugin's CLAUDE.md. Every mismatch is flagged, since one side has to change.
- **Recommended redlines** consolidates drafts for review with counsel before anything goes out. Critical issues without a fallback are flagged for escalation rather than given proposed language.
- **If they won't move** states, for each 🔴 and 🟠 issue, the playbook fallback or "escalate — outside fallback", routed per the escalation table.

Above the title sit a work-product header that varies by role and a caution. The review inherits the confidentiality and privilege status of the vendor terms, which are typically under NDA, so distribution beyond the privilege circle can waive privilege and breach the NDA.